Requests reach a university's facilities coordinator from every department. She logs each one, forwards it to the right crew, chases a sign-off and then tells the requester how things stand. She has never written a line of code and has no developer to borrow.

AI Studio is the part of Asana where users build AI automations. Asana's Claude Marketplace listing names four things that can be built there: intake, routing, approvals, and status updates. The listing adds that no code is required.

Her routine lines up with that list. Logging requests is intake, forwarding them is routing, the sign-off is an approval, and the note back to the requester is a status update. Asana is listed on the Claude Marketplace as an agentic work management platform powered by Claude.